A gallery's lawyer represents an artist who reworks other people's photographs into prints. The artist assumes that changing an image's look and meaning makes the reuse safe, and the lawyer wants a first pass on that assumption. The infringement-triage skill in the ip-legal plugin of anthropics/claude-for-legal names two recent fair-use touchstones: *Google LLC v. Oracle America, Inc.*, 593 U.S. 1 (2021), and *Andy Warhol Found. for the Visual Arts, Inc. v. Goldsmith*, 598 U.S. 508 (2023). Transformativeness belongs to the first fair-use factor, the purpose and character of the use. The skill tells Claude to flag that analysis carefully because *Warhol* narrowed the scope of transformative use and is still being applied by lower courts. The triage gives a fair-use balance without concluding, and the lawyer decides how to advise the artist.